Before a new legal response template is drafted, seven questions get asked. Four concern the use case: the inquiry type, its frequency, the typical audience and the typical urgency. Three concern required elements: the information every response must include, the regulatory requirements that apply and the organizational policies governing this kind of response. They make up the first two steps of the Template Creation Guide in the legal-response skill of Anthropic's Legal Productivity Plugin.